Piotr uses Claude Code through Vertex, and his deskmate runs it with telemetry disabled. Both had read about a double left-arrow shortcut and about tools running in a streaming fashion, and both assumed that their setups were left out.

Claude Code 2.1.154, released May 28, 2026, extended both behaviors to them. Streaming tool execution, previously behind a feature flag, became always enabled, including when telemetry was disabled and on Bedrock, Vertex, and Foundry. In the same release, pressing `←←` to open the agents view began working on Bedrock, Vertex, and Foundry, and with telemetry disabled.

What Piotr and his deskmate needed was the right version, which `claude --version` reports. On a release that included these changes, streaming tool execution was already on, and `←←` opened the agents view.